**`compact_before_next_turn()` in the Anthropic Ruby SDK tool runner**

`compact_before_next_turn()` is a method that version 1.73.0 of the Anthropic Ruby SDK added to the tool runner on 2026-09-22. The release included two more tool-related features, both in beta: inline tool definitions and MCP tool-list pinning, where MCP stands for the Model Context Protocol. Support for the `claude-opus-5-5` model came in that version too.

```ruby
# runner is a tool runner, SDK 1.73.0 or later
runner.compact_before_next_turn()
```